Step 0 of the `/chronology` skill in Anthropic's claude-for-legal repository (litigation-legal plugin) is a privilege gate that runs first, every time. Claude is told not to extract any events until the user picks one of three privilege postures. Posture A means all sources are cleared. Posture B means they are mixed or not yet screened. Posture C means abort and screen first: the skill pauses, the user screens the documents, and then returns to re-run it.